A biotech company froze all local Claude Desktop tools during a review, and the review is finished. Operations director Anneke must now reopen access, and she is choosing between bringing back only the approved tools and letting staff install whatever they like.

The freeze was **Block all desktop extensions**, a beta control on Enterprise plans that needs Claude Desktop 4.29.0 or later. Desktop extensions are local MCP servers that members install, and the approved ones sit on the organization's allowlist. Both ways of undoing the block are in **Organization settings > Connectors**.

For the approved tools only, Anneke selects **Allow only the extensions on the list**.

For any extension, she turns off the **Limit the desktop extensions that your team can install on their desktop.** toggle. A dialog titled **Allow any desktop extension?** appears, and she selects **Allow any extension**.